A travel-planning app has an admin screen where staff can type sites that the agent should avoid. When nobody types anything, the backend sends `[]`, and saving the agent fails.

Claude Managed Agents rejects an empty `allowed_domains` or `blocked_domains` list on the `web_search` and `web_fetch` tools. These lists name the only hosts a tool can reach or the hosts it can never reach, and each needs at least one domain. To say "no restriction", omit the field or send `null`. When the admin box is blank, the backend should produce this:

```json
{
  "type": "agent_toolset_20260401",
  "configs": [
    { "type": "web_fetch", "name": "web_fetch", "enabled": true, "blocked_domains": null }
  ]
}
```

Dropping the `blocked_domains` key entirely has the same meaning. Sending `[]` returns a 400 `invalid_request_error`.